Stale prompt text splits into two categories in Anthropic's per-pattern support-desk measurement on Claude Opus 5. Instructions followed too literally cost money: taking out "verify twice" cut the cost per ticket, and taking out "be maximally thorough" cut it almost as much. Text that no longer fits the model costs accuracy. A retired thinking setting, contradictory rules, and a hand-rolled scratchpad conflicting with the model's own thinking each restored accuracy once removed.